# How to approve a spend limit increase request with curl

An organization member who has been blocked by a spend limit can have a pending increase request. The Claude Admin API endpoint Approve Spend Limit Increase Request resolves such a request by writing a per-user spend limit for the requester and moving the request to `approved`.

**Step 1. Choose the amount.** The `amount` field is a string holding a non-negative integer in minor currency units. For an organization billed in USD, a $500.00 cap is written `"50000"`.

**Step 2. Choose the period.** It can be `"daily"`, `"weekly"` or `"monthly"`. If you omit it, the period the member was blocked on is used.

**Step 3. Send the POST request** with the request's ID in the path:

```bash
curl https://api.anthropic.com/v1/organizations/spend_limit_increase_requests/$SPEND_LIMIT_INCREASE_REQUEST_ID/approve \
    -H 'Content-Type: application/json' \
    -H 'anthropic-version: 2026-10-21' \
    -H "Authorization: Bearer $ANTHROPIC_API_KEY" \
    -d '{
          "amount": "50000",
          "period": "monthly"
        }'
```

This call carries three headers. The key travels as a bearer token in `Authorization`, `Content-Type` declares a JSON body, and the optional `anthropic-version` header is set to `2026-10-21`.

**Step 4. Check the result.** An HTTP 200 response is an object whose `type` is `"spend_limit_increase_request"` and whose `status` is `"approved"`. It also includes `id`, `actor`, `created_at`, `period`, `resolution`, `resolved_at`, `resolved_by`, `spend_limit` and `spend_summary`.

**Step 5. Handle failures.** Like every method of the Claude API, this one can return the general HTTP errors, in addition to an error code of its own, `sandbox_egress_restricted`.

Anthropic emails the requester about the approval unless the body sets `suppress_notification`.